In the triage-nda skill of Anthropic's legal plugin (knowledge-work-plugins repository), a non-disclosure agreement rated RED, meaning it has significant issues, is routed to full legal review with the instruction "Do not sign." The skill gives three ways forward for such an NDA: negotiation, a counterproposal using the organization's standard form NDA, or rejection of the agreement.